**Q: Anthropic approved our Sign in with Claude app a while back, and it's currently restricted to our org. What does it take to let the public in?**

Since the OAuth app already has Anthropic's approval, the **Any Claude user** option is available to you under **Who can link** on the app's **Settings** tab in the Claude Console. It has one more condition: the app's homepage must be on a proven domain, meaning one that you've shown you control, which is done with a DNS TXT record.

An organization-only app that Anthropic hasn't approved gets **Test users only** in its place and has to be published. Opening an app to outsiders can also stop members from signing in until Anthropic approves it. All of this is part of the Sign in with Claude beta.